**The Bash `if` filter on Claude Code hooks is best-effort**

The `if` field narrows which Bash commands trigger a Claude Code hook, but it doesn't filter precisely in every case. A pattern that specifies more than the command name, such as `Bash(git push *)`, runs the hook anyway when the command contains `$()`, backticks, or `$VAR`; `echo $(date)` is one such command. When Claude Code can't split the Bash input into subcommands, it runs the hook without applying the pattern. To enforce an allow or deny, use the permission system rather than a hook.